# Code review: a Python call ported to Claude Platform on AWS

The submitted change targets Claude Platform on AWS, where Anthropic operates the Claude API behind an AWS account. It uses the Python SDK's beta `AnthropicAWS` client.

```python
from anthropic import AnthropicAWS

client = AnthropicAWS()

message = client.messages.create(
    model="anthropic.claude-opus-5-6",  # wrong
    max_tokens=1024,
    messages=[{"role": "user", "content": "Hello!"}],
)
```

**Blocking: the model string.** The `anthropic.` prefix is a Bedrock-style convention and has no place here, and neither do ARNs. Model IDs on Claude Platform on AWS match the first-party Claude API character for character. The corrected call to Claude Opus 5.6 is:

```python
message = client.messages.create(
    model="claude-opus-5-6",
    max_tokens=1024,
    messages=[{"role": "user", "content": "Hello!"}],
)
```

**Approved: the scope of the port.** The endpoints are those of the first-party API. A port changes the base URL (hostname `aws-external-anthropic.{region}.api.aws`), the authentication method, and the `anthropic-workspace-id` header. `AnthropicAWS` builds the URL from the region, signs requests with SigV4 and sends the header.

**Author's question: do follow-up features need AWS-specific variants?** Adaptive thinking and the effort parameter take the same parameters as on the Claude API, as does extended thinking on the models that support it. All tool use capabilities are available, along with SSE streaming, batch processing, the Files API and code execution in Anthropic's managed sandbox. Prompt caching offers the 5-minute TTL, the 1-hour TTL and automatic caching.

**Note for the planned spreadsheet export.** Agent Skills, whether pre-built or custom, are specified through `container.skills`, the parameter that the Claude API uses. The pre-built Excel Skill needs no extra setup, and the same holds for PowerPoint, Word and PDF.